**Q: Any checklist for designing good Claude Code slash commands?**

The command-development skill in Anthropic's plugin-dev plugin lists five design practices:

1. Give each command a single responsibility: one command, one task.
2. Write clear descriptions that are self-explanatory in `/help`.
3. Make dependencies explicit by using `allowed-tools`, the frontmatter field that specifies which tools a command can use, when needed.
4. Always provide `argument-hint`, the frontmatter field that documents the expected arguments.
5. Name commands consistently with a verb-noun pattern, such as review-pr or fix-issue.

The `allowed-tools` advice applies only when a command needs it, whereas the skill words the `argument-hint` advice as "always".